**Ask an API engineer: "Do I have to write the Claude fallback logic myself?"**

*I run a writing assistant on Claude Fable 5 through the Claude API. When a request is refused, I want another model to answer. Is that my code's job? And if it isn't, will I lose track of which model wrote what?*

You have a choice. Fallback, which means passing a refused request to another model, can live in your own code, or it can happen through server-side fallback, where another model takes over the response.

If you write it yourself, start from Claude Platform's example "Retrying a refused request on another model". Your code detects the refusal and then sends the request to a second model. The third part is easy to forget: the conversation stays on that second model afterward, so your writer's next message goes there too.

If you choose the server-side route, you can still tell who wrote what. An application that streams a response with server-side fallback can mark the spot where the other model took over, and it can find out which model answered. The example "Streaming a response with server-side fallback" demonstrates both. In your editor, that could be a small divider in the draft and a label under the reply.

Since you use Claude Fable 5, also read the cookbook guide "Classifier fallback and billing for Claude Fable 5". It walks through detecting a refused request and falling back to another model, and it shows two options: one on the server and one in the SDK.